Nadia manages scheduling software for a chain of dental labs, and the agent she is defining only needs to reword technician handover notes. She wants it unable to run shell commands, yet she would rather not give up the other built-in tools to get there.

Claude Managed Agents (beta, header `anthropic-beta: managed-agents-2026-04-01`) lets her remove that one tool by name. The built-in tools come from the agent toolset, an entry of type `agent_toolset_20260401` in the `tools` array of the `POST /v1/agents` body. Setting `"enabled": true` in `default_config` leaves the toolset on, and a single object in `configs` takes `bash` away:

```json
{
  "type": "agent_toolset_20260401",
  "default_config": { "enabled": true, "permission_policy": { "type": "auto" } },
  "configs": [
    { "name": "bash", "enabled": false },
    { "name": "web_fetch", "enabled": false },
    { "name": "web_search", "enabled": false }
  ]
}
```

The web tools are off here only because handover notes need no web access. Under the `auto` policy, a call can pause for her approval.